At a media analytics firm, an engineer set up an agent that compiles a nightly audience report, then moved to another company. The admin revoked her Google Cloud access and assumed her nightly job would end with it. The next morning a fresh report had been produced anyway.

This is expected on Claude Models on Google Cloud (Anthropic managed). The job is a scheduled deployment in Claude Managed Agents (beta), an agent that starts sessions on a cron schedule, and on that platform a deployment keeps running after its creator's Google Cloud access is revoked. Stopping it takes an explicit pause or archive. In the Python SDK:

```python
client.beta.deployments.pause(deployment.id)
```

Pausing suits a team that may still want the report, since it can be unpaused later. For a job that nobody needs, `client.beta.deployments.archive(deployment.id)` ends the schedule permanently, and the deployment can no longer be modified.